The build pipeline that Chen Wei maintains at a retail company runs Terraform with an Admin API key. A teammate now wants the pipeline to attach outside storage to a workspace, and Chen Wei needs to know whether the current credential is enough.

It is not. In the Anthropic Terraform provider (public beta), `inference_data_privacy` on `anthropic_beta_workspace` sets where retained inference data and transcript copies go and whether Anthropic's human review applies. Setting it takes an OAuth token, or an API key that belongs to a user or a service account.

An Admin API key has one narrow use here. It can only set the `safeguards_storage` member to `none`, and only if the organization is on zero data retention and the change doesn't detach storage. Attaching External Storage falls outside that, so Chen Wei switches the pipeline to an API key that belongs to a service account.